Deepak leads a mobile team at a company on Claude's Team plan. At home, on his own Max subscription, he lets Claude click through his apps from the terminal. He wants to know what must be in place before his colleagues can do that at work.

The feature is computer use in the Claude Code CLI, through which Claude opens apps, clicks, types and sees the screen on a Mac. Pro, Max and Ultra plans have it available. For Team and Enterprise plans it is in public beta, with two additional conditions: each person must run Claude Code v2.1.336 or later, and an Owner has to turn on computer use for the organization. Deepak therefore asks an Owner to switch it on and has the team update to at least v2.1.336. Every plan also needs macOS 14 or later and an interactive session.